**Thinking mode and default effort by model**

Claude Fable 5.2, Claude Opus 5.6, and Claude Sonnet 5.6 have adaptive thinking always on. Adaptive thinking means the model decides how much to think, steered by the effort parameter. Claude Haiku 5.5 also supports adaptive thinking, where it is on by default. Effort defaults on the Claude API are as follows:

| Model | Default effort |
| :--- | :--- |
| Claude Fable 5.2 | `high` |
| Claude Opus 5.6 | `medium` |
| Claude Sonnet 5.6 | `medium` |
| Claude Haiku 5.5 | `medium` |